Suppose a finance analyst starts pulling on-chain data into Tres Finance and, a minute later, asks to cross-check balances against DeBank. She wonders whether anything would stop the check while data is still arriving. The TRES Finance plugin's `tres-data-collection-commit` skill names such a safeguard as part of a future enhancement, not implemented in v1. It would be a companion guard inside the `tres-asset-balance-validation` skill that refuses to run, or warns, while a Commit (Tres's data-collection job) is in progress.

The skill calls this guard "the other half of that story." The first half is optionally waiting for the commit to finish by polling `internalAccount.status` and `lastSyncedAt`. In v1, the commit skill only suggests validation as the next step and does not trigger it automatically, because the commit runs asynchronously and the data may not be ready immediately. The analyst opts in once collection has finished.